To see how risk is distributed, which deadlines are approaching and which matters have gone stale across the active portfolio, a user of the litigation-legal plugin from anthropics/claude-for-legal runs:

```
/litigation-legal:portfolio-status
```

Putting a legal hold (a preservation notice) in place, or refreshing an existing one, means drafting the hold memo, updating the log and scheduling the refresh. The plugin handles those three steps with:

```
/litigation-legal:legal-hold
```